An online retailer builds product catalog files for hundreds of suppliers, all judged by one quality checklist. The developer pastes the full checklist text into every session's request.

In Claude Managed Agents (beta), that checklist is the `rubric` of a `user.define_outcome` event, the event that gives a session a task to iterate on under a grader. The field is required. Its content is Markdown with explicit criteria that can each be graded independently, for example "CSV has a numeric `price` column".

Two shapes are accepted, shown here as Python values:

```python
{"type": "text", "content": RUBRIC_MD}
{"type": "file", "file_id": rubric.id}
```

The inline text form is what the developer uses today. For reuse, upload the Markdown once with `client.files.upload(...)` in the Python SDK, keep the result as `rubric`, and reference its ID in the file form from every supplier's session.